Priya maintains a plugin marketplace where outsiders keep submitting entries that point to their own repositories. Her CI already checks that the marketplace file is well formed, but nothing looks at what a newly added plugin actually does.

The tool for that gap is scan-plugins, a composite GitHub Action in the anthropics/claude-plugins-community repository, found at `.github/actions/scan-plugins`. It runs a Claude-based policy and safety scan of the external marketplace entries that changed. It is a companion to two other actions in the same repository: validate-plugins, the gate that validates the marketplace and changed plugins, and bump-plugin-shas, which finds stale external SHAs and opens one pull request. Priya adds it as a step, pinned to a commit SHA, never `@main`:

```yaml
      - uses: anthropics/claude-plugins-community/.github/actions/scan-plugins@<PINNED-SHA>
        with:
          anthropic-api-key: ${{ secrets.ANTHROPIC_API_KEY }}
```